**Before I write a parser: what does a successful response look like when I retrieve a Plugin version?**

Get Plugin Version (`GET /v1/organizations/plugins/{plugin_id}/versions/{version}`, in the Plugins API for Claude Enterprise organizations without HIPAA readiness enabled) returns a `PluginVersion` object. In an example 200 response, `type` is `"plugin_version"`, and the fields are `id`, `plugin_id`, `display_name`, `description`, `manifest_version`, `release_notes`, `reach`, `components`, `content_scan`, `created_at` and `created_by`. The excerpt below omits `components`, `content_scan` and `created_by`, which hold nested data.

```json
{
  "id": "pluginver_01KaZmQpRsTuVwXyZ2b4c6d8",
  "created_at": "2026-03-14T09:26:53.589793Z",
  "description": "Reviews pull requests against your team's conventions.",
  "display_name": "Code Review Helper",
  "manifest_version": "1.2.0",
  "plugin_id": "plugin_01JyHfbRkZvD1gW7oTqXc3Ne",
  "reach": "contained",
  "release_notes": "Adds a review checklist for database migrations.",
  "type": "plugin_version"
}
```